The `/hookify:list` command, part of the hookify plugin in Anthropic's claude-plugins-official repository, opens with a short frontmatter block, meaning the metadata between `---` lines at the top of the file. That block describes the command as "List all configured hookify rules" and restricts it to three tools: Glob, Read and Skill.

```
---
description: List all configured hookify rules
allowed-tools: ["Glob", "Read", "Skill"]
---
```